`nav-tieout`, a skill in the statement-auditor plugin of Anthropic's anthropics/financial-services repository, works from two inputs. The first is a generated limited partner (LP) statement. The second is the period's net asset value (NAV) pack, which Claude accesses via the nav MCP. Given both, the skill instructs Claude to recompute the LP's capital account independently and then compare the result with the statement line by line.